**Q: Why only one task at a time in Anthropic's initiating-coverage skill? Seems slow.**

A: The reason given is quality control. The initiating-coverage skill, an equity research skill in anthropics/financial-services that splits an initiation report into five tasks, scripts a reply for users who explicitly request all tasks together. That reply says executing one task at a time "allows for better quality control and review at each stage." It continues: "We're working on a seamless end-to-end workflow that will make this process more automated, but for now, we'll need to complete each task separately." The end-to-end workflow is described as in progress, not as available, so the skill's instructions still call for each task to be completed separately.